**Design note: a details panel for Managed Agents sessions**

This note maps the panel's rows to fields of the session object (`BetaManagedAgentsSession`) that the Claude API's beta Create Session endpoint, `POST /v1/sessions`, returns.

**Capabilities.** Skills and tools come from the resolved `agent`, the snapshot taken at session creation. The panel splits `skills` into two groups: those managed by Anthropic (`BetaManagedAgentsAnthropicSkill`) and custom ones created by users (`BetaManagedAgentsCustomSkill`). The renderer for `tools` must handle three entry types, namely `BetaManagedAgentsAgentToolset20260401`, `BetaManagedAgentsMCPToolset` and `BetaManagedAgentsCustomTool`.

**Workflow permission.** When the agent's `multiagent` value has the type `multiagent_20261001`, the panel reads its `workflows` member. The type `"disabled"` displays as "cannot start workflow runs". The type `"enabled"` displays as "can start workflow runs" and adds two lines: whether a run's plan may define unsaved agents (`inline_agents`), and which saved agents the plan may use (`predefined_agents`).

**Mounts.** Each item in `resources` gets a row chosen by its `type`. Rows for `github_repository` show `url` and `mount_path`, plus the branch or commit when `checkout` is present. Rows for `file` show `file_id` and `mount_path`. The `memory_store` type has a row of its own.

**Limits and lifecycle.** A null `budget` is shown as "no budget set", and any other value is the spend ceiling enforced on the session. The archive label appears only when `archived_at` holds a date-time, because null means that the session is not archived. A last row reports `async_tools`, which says whether the agent can keep working and respond to messages while its tool calls are running. That setting defaults to disabled at creation and is supported only on select models.